A rep may ask for call prep without saying what kind of call is coming, and in that case the account's context is used to decide. Support tickets combined with falling usage point to a Save call, and expansion signals point to Expansion. For an existing customer with a renewal date, the type is Renewal/QBR (Quarterly Business Review). An active opportunity in the CRM indicates Demo/Evaluation/Negotiation, while a trial with early signals indicates Discovery/Demo. These inference rules for Claude appear under "Identifying the Call Type" in the call-types guide of the partner-built Common Room plugin's call-prep skill.